**Is an idle timeout enough for streaming evals?**

*Asked:* Experienced with async workers, new to evals. My harness streams Claude API responses and kills any connection that goes quiet. That covers hangs, right?

*Answered:* It misses one kind. A hung streaming connection can keep emitting keepalives indefinitely, so it never looks quiet and the inactivity timer never trips. The only thing that reclaims the worker slot is a hard ceiling on the total wall-clock time of each case, enforced regardless of whether the stream appears alive.

When that ceiling fires, write the attempt to `errors.jsonl`, the sidecar file for attempts that produced no scorable output, and class it as a timeout. Never score it as a zero, because that would record a plumbing problem as a model failure.